**Thinking of switching from the Claude API to Claude Platform on AWS. Do I lose any models, or drop to an earlier release stage, for self-hosted workers?**

Neither. The prebuilt self-hosted workers of Claude Managed Agents, which claim queued sessions and run their tool calls on hosts you operate, have the same listed availability on both platforms:

| Platform | API | Status | Models |
| --- | --- | --- | --- |
| Claude API | Managed Agents | Beta | All models |
| Claude Platform on AWS | Managed Agents | Beta | All models |

The switch doesn't take you out of beta either, since the workers are in beta on every model. Keep sending the required beta header, `managed-agents-2026-04-01`, after you move to Claude Platform on AWS.